Pricing strategy and tiers, key features and capabilities, and user experience and reviews are among the topics that the research-agent demo examines when it analyzes a company or product. The technology stack is added to them if it is relevant. In Anthropic's anthropics/claude-agent-sdk-demos repository, the demo's `/competitive-analysis` slash command groups these four items under heading number 2 of its analysis framework, which is titled Product/Service Analysis.